Editing a project's files in another program, or working in a Code session, does nothing to protect that project's chats and tasks from automatic deletion in Claude Desktop on third-party (3P). Actions such as these do protect them in version 20.10192.0 or later: sending a message in a chat or task, opening one, opening the project's page, renaming the project, changing its instructions or folders, adding or removing a file in the app, or a run of a scheduled task in the project. The app treats these as use of the project, and keeps the sessions until the project has gone unused for the retention period.